**I've got a long gap analysis with bracketed labels after the cites. My read is that the ones marked "verify" are the riskiest and I should start my cite check there. Correct?**

Correct. Those labels are source tags, which the reg-gap-analysis skill in Anthropic's claude-for-legal repository attaches to each citation to show where it came from. Examples are `[EUR-Lex]` for a citation retrieved from that research tool and `[web search — verify]` for one found by web search. The skill's cite-check warning says that `verify` tags carry higher fabrication risk and should be checked first. It also notes what is at stake: fabricated or misquoted citations in filed materials have resulted in sanctions. The tags set the order of checking, but any citation should be verified before you rely on it.